The compiled schema cache behind strict tool use (`strict: true` on a Claude API tool definition) holds schemas separately from message content. Entries in it do not receive the same protections for protected health information (PHI) that prompts and responses receive. For this reason PHI must stay out of a strict tool's `input_schema`, even though the feature as a whole is HIPAA eligible.